On Microsoft Foundry, how fast Claude runs is decided by the deployment that receives the request, not by a request field. A developer used to adding `speed: "fast"` on the Claude API should leave `speed` out on Foundry and target a deployment of the fast mode model. Those models have dedicated IDs ending in `-fast`; for Claude Fable 5.2, the ID is `claude-fable-5-2-fast`.